`limit` in the SDK sets the page size of an Admin API list, not the total returned, because iterating fetches further pages automatically. This Python loop therefore covers all Claude Enterprise members, 20 per page:

```python
client = anthropic.Anthropic()

users = client.organization.users.list(limit=20)

for user in users:
    print(f"{user.id}: {user.email} ({user.role})")
```

`--limit` in the `ant` CLI varies by list: it is the total number of results for members and invites, and the page size for groups and roles.